**Turning "be careful" into a concrete list**

The maintainer of an open-source mapping library lets a Claude Opus 4.6 agent work on branches and issues. His prompt says only "be careful," and he worries about a rewritten history, a public comment, or a skipped safety check.

A prompt that has Claude Opus 4.6 confirm risky actions can name examples by category and rule out shortcuts. Anthropic's sample includes:

```text
Examples of actions that warrant confirmation:
- Destructive operations: deleting files or branches, dropping database tables, rm -rf
- Hard to reverse operations: git push --force, git reset --hard, amending published commits
- Operations visible to others: pushing code, commenting on PRs/issues, sending
messages, modifying shared infrastructure

When encountering obstacles, do not use destructive actions as a shortcut. For example,
don't bypass safety checks (e.g. --no-verify) or discard unfamiliar files that may be
in-progress work.
```

He places this after an instruction to ask the user before hard-to-reverse, shared-system or destructive actions, so the list shows what that instruction covers.